`inference_geo` is a parameter of the Claude Messages API that controls where model inference runs for one request. It can be added to any `POST /v1/messages` call on Claude 4.6 and later models, and it accepts two values. With `"global"`, the default, inference may run in any available geography for optimal performance and availability. With `"us"`, inference runs only in US-based infrastructure.